"Invalid rule, try again" was all that a marketplace engineer's script told Claude when a generated rule failed, and that message gives nothing to fix. The content moderation pipeline in the Claude Cookbook guide "Content policy enforcement with Claude" writes errors that name the location and list the valid options. Its Python validator, `validate_document`, returns messages of this shape (lists shortened):

```
bad1.when: unknown field 'creative_has_disclamer' (available: [...])
bad2.when: 'liquor' not in enum for 'ad_category': [...]
```

`bad1.when` points to the `when` condition of the rule with id `bad1`, and the list holds the real field names. During a live compile these exact messages go back to Claude in a fix-only turn of the repair loop:

```python
messages += [assistant(reply), user("Fix ONLY these problems: " + json.dumps(problems))]
```